A brewery's batch-planning dashboard copies whatever arrives at its notification URL straight into a status table. The developer expected full job details and finds rows that are almost empty.

Nothing is broken. Claude Managed Agents webhooks (beta, header `managed-agents-2026-04-01`) deliver the event's `type` and `id` and leave out the full object. The handler is expected to read those two values and then make a `GET` request for the object, for example the session named in a `session.status_idled` event, and fill the table from that response.

The design has two benefits. Every delivery stays small, and a delivery that is retried later never hands over stale data, because the handler reads the object when it processes the event. Deletion events such as `session.deleted` are the exception: no object remains to fetch, so the event itself is final.